# Pre-flight checklist: trialing a photo-tagging job on Claude with an OpenAI SDK

This job sends product photos with instructions and expects JSON tags back. Run through the list before aiming it at Anthropic's OpenAI SDK compatibility layer, the test-oriented route from OpenAI SDKs to the Claude API.

**Inputs**
- [ ] Photos travel as `image_url` parts in `user` messages. The `url` sub-field is fully supported, as are `text` parts and plain string content.
- [ ] Nothing relies on the image `detail` setting or on the user `name`. Both are ignored.
- [ ] Spec sheets sent as `file` parts and voice notes sent as `input_audio` parts are removed, because either type makes the request fail with a 400 error.

**Instructions**
- [ ] Per-photo directions are not placed in `system` or `developer` messages between images. OpenAI's API permits those roles anywhere in a conversation, but the layer hoists them: it concatenates their content with single newlines into the top-level `system` field, ahead of every message. A direction such as "tag only the next photo's colors" would be separated from its photo.

**Output**
- [ ] `response_format` uses `json_schema` with `strict: true`. Both `json_object` and `text` return a 400 error, as does any other value.
- [ ] The schema fits the JSON Schema limitations of Claude's structured outputs.
- [ ] Explanatory text sits in a `description` within `schema`, since `response_format.json_schema.description` is ignored.

**Volume**
- [ ] Throughput is planned around Anthropic's standard rate limits for `/v1/messages`, which also govern this layer.